**`organization_id`, `controls[].id`, and `attestation.attested_at`**

These fields of a Security posture endpoint response (Compliance API) link it to stored Activity Feed activities.

- `organization_id` holds the same value as the activity's `organization_uuid`. The activity's own `organization_id` is different: it carries the `org_` prefix.
- `controls[].id` is the activity's `control`, except that `mdm_cowork_required_organization` counts as `mdm_chat_required_organization`.
- `attestation.attested_at` is the `created_at` of the newest `attested`, `changed`, or `renewed` activity, where the response shows the attestation. Parse both as times before comparing.